`allowed_callers: ["code_execution_20260120"]`, added to a tool definition on the Claude API, makes that tool callable from within code execution. This is the switch for programmatic tool calling, where Claude's scripts invoke your tools inside a container.

```python
{
    "name": "query_database",
    "description": "Execute a SQL query against the sales database.",
    "input_schema": {
        "type": "object",
        "properties": {"sql": {"type": "string"}},
        "required": ["sql"],
    },
    "allowed_callers": ["code_execution_20260120"],
}
```

The request also needs the code execution tool, version `code_execution_20260120` or later. The field guides Claude and is not a security boundary, so a client should still handle a direct `tool_use`.